The Intuit Accountant Suite connector for Claude covers a sequence of bookkeeping tasks on QuickBooks client books. A firm can connect bank and card accounts, then categorize and match transactions as they arrive. It can reconcile each account to its statement and close the books. The connector also lets the firm keep every client's chart of accounts, products, customers and vendors clean and current.